**Responding when someone in a Zoom breakout room asks for help**

A help request from a breakout room leaves the admin two choices in the Zoom Windows Meeting SDK: go to the requester's room or ignore the request. Going there is `IBOAdmin::JoinBOByUserRequest(strUserID)`; ignoring it is `IBOAdmin::IgnoreUserHelpRequest(strUserID)`. The Zoom plugin example (anthropics/knowledge-work-plugins) makes this decision inside a listener class derived from `IBOAdminEvent`, which keeps an `IBOAdmin` pointer and receives the user ID in its `onHelpRequestReceived` override.

```cpp
class BOAdminEventListener : public IBOAdminEvent {
public:
    void onHelpRequestReceived(const zchar_t* strUserID) override {
        m_admin->JoinBOByUserRequest(strUserID);
    }
    void SetAdmin(IBOAdmin* admin) { m_admin = admin; }

private:
    IBOAdmin* m_admin = nullptr;
};
```